Mara, a technical writer, copies a teammate's release-notes helper into her project. The next time she starts Claude Code, a line she has never seen appears:

```text
1 skill or command name refused: run with --debug to see which ([names]), rename, then restart — a name may not hold hidden, direction-changing or blank-like characters, < or >, or be over 256 characters
```

This startup notice means that Claude Code rejected the name of at least one skill or custom command. The affected item either didn't load at all, or it loaded without its `name` field. A name fails if it contains hidden characters, direction-changing characters, blank-like characters, `<` or `>`, or if it runs past 256 characters. Mara runs `claude --debug` from her shell, searches the debug log for `[names]` to identify the item, renames it and restarts the session.